A news-digest app that expects Claude to search the web, fetch pages and run code on the server side will hit a gap on Amazon Bedrock's `bedrock-runtime` endpoint. Web search, web fetch and code execution are unavailable there, and so is the advisor tool. Adding programmatic tool calling, the MCP connector or Agent Skills to the design doesn't work either. The unsupported items fall into two named groups: server-side tools and agent infrastructure.